Someone who wants Claude to pull up a Medicare Part B coverage policy, whether a National Coverage Determination (NCD), a Local Coverage Determination (LCD), a billing article or a recent policy update, needs a link between Claude and the CMS Medicare Coverage Database. That link is the CMS Coverage connector. A person asking about a Part D prescription drug formulary or a Part A inpatient hospital stay will not find that material through it, because the connector handles Part B coverage only.